**A user-level effort default that newer models skip**

Opus 5.5, Sonnet 5.5, Haiku 5.5, Fable 5.2 and newer models do not pick up a default effort level written in `~/.claude/settings.json`, because Claude Code ignores `effortLevel` in that user file for them. Someone who wants one default across all models should put the key elsewhere: in project, local or managed settings, or in settings supplied through `--settings`. From any of those places it serves as the default for every model.